Checking his new evaluation for a Claude-based math homework helper, a developer tries two experiments. He feeds in the answer key as if it were the model's output, and it scores far below full marks. He then feeds in blank responses, and many of them pass.

Each result has a specific diagnosis. The answer key is an oracle, a known-good input that should score near 100%. When an oracle doesn't pass, the harness (the code around the model call) or the grader (the scoring function) is broken. The blank responses are a null baseline, a known-bad input; a constant answer or the majority class would serve too. When the null doesn't fail, the grader is too lenient.

His eval has both symptoms. He should find out why correct answers are rejected and tighten the grader, then repeat both runs before the first full pass.